The Activity Feed of Anthropic's Compliance API keeps an organization's recorded activities for 6 years. A new activity becomes queryable within 1 minute of the moment it occurs. Two exceptions apply to that 1-minute availability: some activities of type `ccr_session_deleted` take longer to appear, and Security posture activities can also arrive later than that.